The workspace in which a file was uploaded sets the boundary of access in the Claude Files API. Any request in that same workspace can reference the file, and files are not scoped to an end user, conversation or session. An ID alone is therefore enough for your API key to reach any upload in its workspace, which is why file IDs from untrusted sources must never be accepted.